Weeks after finishing setup for his budget office, Marcus opens the admin portal and finds the message **A few steps remain before your team can use Claude** showing again. He is sure he cleared it once already and suspects a glitch.

This is how the setup banner in the Claude for Government organization admin portal is meant to behave. The banner goes away once every required item is complete, and it reappears on its own if a required item later becomes incomplete. A spend cap that is set too low is one example of what can bring it back. As the organization owner, Marcus clicks **Resume setup** in the banner to open the organization setup wizard, which shows which items are done and which are waiting on someone else. When every required item is complete again, the banner disappears.